A fitness coaching app runs its workout planner in an EKS pod. The developer must tell the Claude Console which pod identity to trust and needs to know what the mounted token says.

In Workload Identity Federation, the projected service-account token is a JSON Web Token (JWT) signed by the cluster's OIDC issuer, named in `iss`:

```json
{
  "iss": "https://oidc.eks.us-west-2.amazonaws.com/id/6FA42E7BFDE8549CB...",
  "sub": "system:serviceaccount:inference:inference-worker",
  "aud": ["https://api.anthropic.com"],
  "kubernetes.io": {
    "namespace": "inference",
    "serviceaccount": { "name": "inference-worker", "uid": "..." }
  },
  "exp": 1775524120,
  "iat": 1775523520,
  "jti": "..."
}
```

The `sub` claim follows the Kubernetes convention `system:serviceaccount:<namespace>:<service-account-name>`. The `serviceAccountToken` projection sets `aud` to `https://api.anthropic.com`. The `kubernetes.io` claim holds the namespace plus the service account's name and uid, and `exp`, `iat` and `jti` complete the token. The federation rule for the Claude API matches `sub` through `subject_prefix`, along with the Anthropic audience.